Authorized revenue-cycle teams are the intended recipients of "concise normalized results" about healthcare claims from one plugin in the Claude marketplace. To produce those results, the listing says, each inquiry is sent to the appropriate payer (the party that pays the claim), and matching information specific to that payer is requested in cases where it is needed. The plugin described this way is Substrate Claim Status, which needs a Substrate account.